Twenty minutes after a hackathon at an agricultural sensor company wraps up, the organizer pulls the day's Claude Code numbers to announce which participant made the most commits. The final stretch of work is missing, and she suspects her script is dropping rows.

The script is fine. In the Claude Code Analytics API, data usually shows up within 1 hour after user activity completes, and responses leave out anything that is not yet more than 1 hour old. That cutoff exists so that paging through results with the `next_page` cursor stays consistent.

The fix is timing: wait until the last session is over an hour old, then repeat the request with the same `starting_at` date. One participant can have several records for a day, so she adds up `commits_by_claude_code` across each person's records.